Does any sub-feature of Claude Managed Agents (beta) have a different HIPAA status from the rest? None does. Listing, streaming, interrupting, or archiving the session threads of a multiagent session falls under the same rule as every other Managed Agents sub-feature. That rule is that Managed Agents is not eligible for HIPAA.